Comparing models for a trivia-question generator, a developer sends the same prompt to Claude Sonnet 5.6 and Claude Sonnet 5.5 with no extra settings. He assumes both are working equally hard, which would make the comparison fair.

They start from different defaults for the effort parameter, the control over how many tokens Claude spends on a response. Claude Opus 5.6, Claude Opus 5.5, Claude Sonnet 5.6 and Claude Haiku 5.5 default to `medium`. Every other model that supports effort, Claude Sonnet 5.5 included, defaults to `high`.

To know which level each run uses, he sets `output_config.effort` in the Messages API request, for example `output_config={"effort": "medium"}` in Python. Naming a model's default changes nothing: it produces exactly the same behavior as omitting the parameter. In Managed Agents, the default for some models differs from the Messages API default.